Three people start on Monday, and the head of people operations at a growing software firm expects them to spend weeks getting up to speed. He wonders whether any company has shortened that stretch after adopting AI tools.

Deepgram, which builds speech-to-text and text-to-speech models, is one reported case. According to Anthropic's Deepgram case study, after the company rebuilt its engineering on Claude, new hires onboarded in hours and days rather than weeks. The result was described as company-wide, not limited to a single team.

The case study also records how access and shared know-how were arranged. Deepgram made a hard cutover to Claude Enterprise in mid-2026, and new-hire accounts were auto-issued before day one. Reusable solutions were saved as SKILL.md files in the shared deepgram/agents repository for the whole company to use and improve.